A property manager named Devin needs to know whether a local plumbing supplier can hold a part for pickup. He can't sit on the phone during a tenant walkthrough, and afterward he wants more than a vague "it went fine." He wants to see what was actually said.

The PlaceCall plugin from the Claude marketplace fits this need because it places real outbound phone calls to US businesses on the user's behalf and then reports back in a structured result. That result has three parts: whether the task was completed, what the business said, and a transcript of the call. Devin can check the first part to see whether the supplier agreed to hold the part, read the second for the supplier's answer, and open the transcript for the exact exchange.